Starting from a customer's user profile ID, for example `uprof_011CZkZCu8hGbp5mYRQgUmz9`, a Python script can find the buckets registered for that customer under Enterprise Frontier Safeguards (EFS). Create an `anthropic.Anthropic()` client that uses a Claude Admin API credential, pass the ID in a list, and read `storage.id` from each result. The method, found in the SDK's `beta` namespace, is `client.beta.organization.external_storage.list()`.

```python
client = anthropic.Anthropic()

storages = client.beta.organization.external_storage.list(user_profile_ids=["uprof_011CZkZCu8hGbp5mYRQgUmz9"])

for storage in storages:
    print(storage.id)
```